**Should I unset env vars in my test harness before building a client?**

*Every test constructs its Claude client with an explicit key, but our CI boxes also have `ANTHROPIC_AUTH_TOKEN` and a profile on disk. I worry the SDK will fall back to or merge those.*

It won't. In the Python `anthropic` SDK v2 and the TypeScript `@anthropic-ai/sdk` v1, both on Claude API version `2026-10-21`, a credential supplied in code is the only one the client uses. The client doesn't search the environment or the disk for another.

```python
client = Anthropic(api_key=key)
```

```typescript
const client = new Anthropic({ apiKey });
```

Python users will recognize this, since v1 already worked that way. Environment variables and profiles matter for credentials only when you pass none in code.